Someone on Claude Academy who arrives at a closing quiz about the builder's toolkit, the 4D Framework, AI-assisted product requirements and acceptance tests, and judging what AI produces has reached the end of AI Fluency for Builders. The course finishes with this final quiz, which serves as the check a learner passes, at 80% or higher, before the completion badge appears in their account.